`archive(ServiceAccountArchiveParams)` is the method that retires an organization service account in the Anthropic Rust SDK. It lives on the beta resource `client.beta().organization().service_accounts()`, calls `POST /v1/organizations/service_accounts/{service_account_id}/archive`, and returns a `BetaServiceAccount` when awaited. That resource offers no `delete` method, so service accounts are archived rather than deleted.

```rust
// params is a ServiceAccountArchiveParams; returns BetaServiceAccount
client.beta().organization().service_accounts().archive(params).await
```